Someone with the admin role has to perform the first step of offering Enterprise Frontier Safeguards (EFS) to customers on Claude Models on Google Cloud (Anthropic managed) or Claude Platform on AWS, which is accepting the terms. That person goes to https://platform.claude.com/settings/grants, the Claude Console page called Grants or Programs. A button there labeled **Open Verification Portal** leads to the place where acceptance happens, the Verification Portal.